**Prefilling the name and URL of an unlisted MCP server**

To save users from typing a server address into Claude, a developer can send a link that fills in the **Add custom connector** dialog. For a server at `https://mcp.example.com/` displayed as Example, it looks like this:

```text
https://claude.ai/customize/connectors?modal=add-custom-connector&connectorName=Example&connectorUrl=https%3A%2F%2Fmcp.example.com%2F
```

The percent-encoded server address goes in `connectorUrl`, the name users see goes in `connectorName`, and the only valid value of `modal` is `add-custom-connector`. A URL built this way is a custom connector install link.